# Pre-launch checklist: input size for a web research agent on Claude Platform

The agent in this example fetches web pages, reads chart screenshots and connects to an MCP server. Four input-trimming features apply, one for each source of unneeded tokens.

**Fetched pages**
- [ ] Dynamic filtering is in use in the web fetch tool, keeping page boilerplate out.

**Images**
- [ ] Screenshots go through image resizing so that vision inputs are right-sized. Image resizing and tool search paid off even with prompt caching enabled in Anthropic's test on an earlier model: they reduced the cost of triaging 20 real bug reports with screenshots from a public repository, and of a variant with 2.6 times the tokens.

**Tool results**
- [ ] Multi-call steps have been considered for programmatic tool calling, where only a filtered result enters the context.

**Tool definitions**
- [ ] Rarely used tools are marked `defer_loading` behind tool search, which loads each definition only when needed. On an earlier model, Anthropic saw a flat $0.56 run cost this way at catalog sizes up to 502 tools.
- [ ] The 3 to 5 most used tools remain loaded, so Claude reaches them without searching.
- [ ] The MCP server's toolset is deferred on the MCP connector:

```text
default_config: {defer_loading: true}
```

For a public GitHub MCP server, on that same earlier model, this setting reduced run cost with accuracy unchanged.

- [ ] The request includes a tool search tool. In Anthropic's runs that deferred the toolset but omitted tool search, the server's tools were never called.